Before hobbyists could get help from a 3D-printer tuning app, they had to fill in a form: choose a configuration file, choose an operation, then type the problem. Most gave up at the first field. The developer wanted a single text box.

The text editor tool on the Claude API makes that possible. A conversation begins with a Messages API request that holds two things: the tool, defined with `"type": "text_editor_20250728"` and `"name": "str_replace_based_edit_tool"`, and a user prompt that might call for examining or modifying files. "Can you fix the syntax error in my code?" is a typical prompt.

From there the model, for example `claude-opus-5-6`, assesses what it needs to look at. It answers with a `tool_use` content block containing a `view` command for a file or a directory. The app reads that path itself and returns what it finds.